Per-token price lists do not predict which Claude model will be cheapest for an application. The comparison that does is cost per completed task, measured on the application's own traffic, and the candidate list should include the larger model at reduced effort. One Anthropic coding subset illustrates why: a model priced at twice the token rates of the tier below, run at `low` effort, matched that lower model at its default effort and cost about 7% more per solved task.